**Code review: the write step of a Claude Tag sync script (Python)**

The script reconciles Slack channels with a repository through the Claude Tag API, a beta available to Claude Enterprise organizations only. For a channel whose configuration declares neither setting, it sends:

```python
client = anthropic.Anthropic()

channel = client.beta.organization.claude_tag.slack_channels.update(
    "slch_011CZkZmRt4vNq8sHbYw2KdX",
    settings={"enabled": None, "guest_policy": None},
)
```

**The overall shape is right.** A sync looks up channels by Slack's IDs, sets up missing ones, compares stored values against the configuration, sends differences and clears whatever is undeclared.

**Please add a check before writing.** A sync can end running sessions or let Claude answer where it previously didn't. Three changes deserve a flag:

- Any change to a guest policy, which sets what Claude does while a Slack guest is present, can end running sessions.
- If this channel stores `enabled` as `false`, clearing it can turn Claude on.
- If it stores a guest policy of `restrict`, clearing it can let Claude answer with a guest in the channel.

**Don't extend the clearing to reply mode.** Reply mode sets how Claude takes part in a channel. Clearing a stored one returns `400`. Include it only when the configuration declares a value.

**Handle `runner_pool_restricted`.** The API can refuse the environment setting with this error, which concerns a restricted runner pool, an environment limited to some members. Send the remaining settings again and tell an organization owner about the mismatch.